Chloe, a mobile developer, opened Claude Code on Monday and met a prompt asking her to approve settings she had never written. She messaged the help desk, suspecting a fault.

The prompt is the security approval dialog. Her company uses a Claude apps gateway, whose managed policies deliver settings over the network, so the Claude Code CLI asks each developer before applying sensitive ones. These include:

* `hooks`
* `env` variables that require approval, such as proxy and base-URL variables and the `OTEL_EXPORTER_OTLP_ENDPOINT` value pushed by the gateway's telemetry settings
* shell-execution settings such as `apiKeyHelper` and `statusLine`
* `sandbox.bwrapPath`, `sandbox.socatPath`, and `sandbox.ripgrep`
* sandbox settings that intercept traffic, inject credentials, or weaken isolation, such as `sandbox.network.tlsTerminate` and the proxy port settings

Chloe's administrator had added a hook. If she declines, Claude Code exits that session rather than applying the policy.